# Organization-wide Bash sandboxing in Claude Code

Bash sandboxing is a Claude Code feature in which the operating system restricts the shell commands that Claude runs. It limits two things: the places those commands can write to, and the websites and servers they can connect to. An administrator who wants this on all of an organization's computers writes a sandboxing policy and delivers it through managed settings. The rollout should begin on one test computer for each platform.

The key that turns the feature on is `sandbox.enabled`. When managed settings set it to `true`, Claude Code enables Bash sandboxing, and the managed value takes priority over whatever value a developer has set.

```json
{
  "sandbox": {
    "enabled": true
  }
}
```

## Platform support

What a computer needs depends on its operating system:

| Platform | Requirement |
| - | - |
| macOS | Nothing to install |
| Linux | The `bubblewrap` and `socat` packages |
| WSL2 | The `bubblewrap` and `socat` packages |
| Windows | Sandboxing runs only in WSL2 |

On Ubuntu, an administrator should also check whether bubblewrap needs an AppArmor profile.

## Limits

Bash sandboxing is not a security boundary, and a managed policy does not turn it into one. Some tools and commands still run unsandboxed while the policy is in force. Developers can also take more commands out of the sandbox by listing them in the `excludedCommands` key.